**Surely the 4.x generation is too old for something called "frontier" safeguards? We haven't migrated yet.**

The name doesn't exclude it. Enterprise Frontier Safeguards (EFS) for customer traffic, which keeps eligible customers' safety data in a bucket that you or they hold, supports six 4.x models on the Claude API and on Claude Models on Google Cloud (Anthropic managed). Four are Opus: Claude Opus 4.8, 4.7, 4.6 and 4.5. The remaining two are Claude Sonnet 4.6 and Claude Haiku 4.5. Support is in beta and uses the Messages API. None of the six is named for Amazon Bedrock (bedrock-runtime) or Claude Models on Google Cloud (Google managed), so confirm which platform you serve from.